Kwame builds the offboarding workflow for a regional hotel group. After his code takes a departing employee off the group's Anthropic organization, it should write a log line saying what kind of thing was deleted and which person it was. He needs to know which fields to read.

Anthropic's organization Users API defines a `UserRemoveResponse` object for removals made with `DELETE /v1/organizations/users/{user_id}`. Two of its fields answer his question:

```
type: "user_deleted"
user_id: string
```

The `type` field gives the deleted object type. For Users it is always `"user_deleted"`, and that value is also the field's default, so Kwame can compare against one fixed string. The `user_id` field is a string holding the ID of the User, which tells his log exactly which member was removed.